Back from a week off, a program manager faces an eighty-reply Slack thread about a database migration. She needs to know the outcome, give leadership something readable, and find out what is stuck. Scrolling and taking notes would take her morning.

Claude Tag has a short starter prompt for each of the three jobs. To catch up on the discussion:

```text
what got decided in this thread, and what's still open?
```

To create an artifact, here a document built from the conversation:

```text
turn this thread into a one-page decision doc
```

To track the project:

```text
where are we on the migration? What's blocked and on whom?
```

She sends these to Claude in Slack, and for other projects she swaps in the relevant name in place of the migration.